**Claude beyond the engineering role at DoorDash**

DoorDash introduced Claude Code sometime in 2025, according to co-founder and CTO Andy Fang, who spoke with Claude Code's creator, Boris Cherny of Anthropic, in an Office Hours conversation. Fang dated the true inflection point later, probably to the beginning of 2026 or late 2025. From then on, he said, the company observed a correlation between adoption of Claude Code and how much its teams got through.

The gains for individual engineers could be large. Fang described one engineer who finished a massive code migration alone in three weeks, work that historically would have occupied four engineers for over a quarter.

DoorDash also encouraged adjacent functions, meaning roles that work alongside software engineering, to adopt Claude. The clearest case was design: the company set goals for its designers to start shipping code to production. Fang was candid about the outcome, saying, "It didn't go 100% smoothly." He still judged the effort very good directionally, because it forced designers to think about how to get directly embedded in the software development process.

By the time of the conversation, Fang said, a lot of DoorDash's best teams had designers and product managers embedded directly in the software development cycle. Everyone in those arrangements was using Claude, in Fang's words "to basically empower themselves."